Each time a language-learning company starts a new course app, someone clicks through a web interface to give it a separate area for its Claude usage. A backend developer wants to script that step, and she assumes that she first needs a privileged secret string for administration.

On Claude Models on Google Cloud (Anthropic managed), the separate areas are workspaces, and they can be managed both in the Claude Console and through the Admin API. Scripting is therefore possible. The secret string is the wrong assumption: this platform supports no API keys, and that includes Admin API keys. Requests authenticate with Google Cloud credentials instead.

Her script uses Google Cloud credentials and sends its Admin API workspace calls to the base URL without the workspace, which is the address that the workspace endpoints use on this platform.